**The `user:sessions:claude_code` scope**

`user:sessions:claude_code` is the scope that grants control of Claude Code cloud sessions. It is capped server-side at 30 days. As a result, no long-lived CI token currently exists for dispatching cloud sessions from ephemeral CI runners, for example when testing a self-hosted environment (public beta on Team and Enterprise plans). `claude setup-token` doesn't fill the gap: the token it mints lasts one year but is inference-only and doesn't cover this scope.